**The `compaction` parameter has no place in a message thread**

The `compaction` parameter requests on-demand compaction, a beta Claude feature in which the application decides when a conversation gets summarized. It is among the features that message threads don't support. Threads do have a different option on three platforms: the Claude API, Claude Platform on AWS and Claude in Microsoft Foundry. There, a thread accepts one form of threshold compaction, which compacts at a token threshold.